Render's official MCP server, available as a connector in the Claude marketplace, can create and deploy three kinds of things on Render: web services, static sites and cron jobs. AI apps and agents do this work through natural language, within a workspace that the user chooses. The server's tools for it include these:

```
create_web_service
create_static_site
create_cron_job
update_static_site
update_cron_job
list_services
get_service
```